`aws-sdk-bedrockruntime` is the AWS gem that sits beside the Anthropic Ruby SDK in the base setup for Claude on Amazon Bedrock's `bedrock-runtime` endpoint. The `anthropic` gem is constrained to `~> 1.0`, the last major version before API version `2026-10-21`. A different gem, `aws-sdk-bedrock`, is AWS's Bedrock client, and it is added only for Anthropic's example that lists available models.

```ruby
# Gemfile
gem "anthropic", "~> 1.0"
gem "aws-sdk-bedrockruntime"
```